`az keyvault show` is the first command to run when preparing an Azure Key Vault for a Claude customer-managed encryption key (CMEK). Run it in the Azure CLI or Cloud Shell to check the vault, and copy `properties.vaultUri` (the vault URI) and `properties.tenantId` (the tenant ID).

```bash
az keyvault show --name <your-vault-name> \
  --query "{uri:properties.vaultUri, tenantId:properties.tenantId}"
```

For the lowest latency, use a vault in `northcentralus` or `eastus2`.